The report style guide of Clinical Trial Forecast, a skill in Anthropic's anthropics/life-sciences repository that estimates the probability that a registered clinical trial meets its goal, lives at `prompts/STYLE_GUIDE.md`. One of its headings is "Attention proportional to load". The rule under that heading tells Claude how to share out space and prominence in the report: they follow what is load-bearing for the forecast's uncertainty. The mechanics of the simulation model do not decide what gets room.